A linear algebra lecturer wants many vectors in a k-dimensional space with the property that whichever k of them a student picks, none is a combination of the others. Checking every subset by hand is out of the question.

The math-olympiad skill lists a ready answer as its "moment curve for distinctness" pattern, in the reference file `known_constructions.md` of the GitHub repository anthropics/claude-plugins-official. When n objects in ℝ^k are needed such that "any k are independent", or under a similar genericity condition, the moment curve supplies them:

```
(1, t, t², ..., t^{k-1})
```

The lecturer evaluates this vector at n distinct values of the parameter t. Any k of the resulting vectors form a matrix whose determinant is a Vandermonde determinant, and these are nonzero, so the k vectors are linearly independent. The condition to keep is that the n parameter values must be distinct.